`/code-modernization:modernize-assess` is a command in Anthropic's code-modernization plugin for Claude Code. Its description poses the question "What am I dealing with?", and the command answers it for a legacy codebase with an inventory, a view of complexity, technical debt and security findings, and a recommended modernization pattern. It accepts arguments in one of two forms, either a single system name with an optional flag or a portfolio directory:

```
<system> [--show-secrets] | --portfolio <parent-dir>
```